**Q: I've come across three different `mcp-client-...` strings while reading about Claude's MCP connector. What's the status of each one?**

The MCP connector, which links the Claude Messages API to remote Model Context Protocol servers, is in beta, and these strings are its beta header values:

- `mcp-client-2026-11-21` is the beta header listed in the feature's metadata.
- `mcp-client-2025-11-20` is the value that Anthropic's basic Python example passes to `client.beta.messages.create`.
- `mcp-client-2025-04-04` identifies the previous version of the feature, which is deprecated.

In the Python SDK, the value goes in the `betas` argument, as in that basic example:

```python
betas=["mcp-client-2025-11-20"]
```

If you find `mcp-client-2025-04-04` in older code or a copied snippet, that code targets the deprecated version.